**`--directory` in a plugin's `uv run` command**

`--directory ${CLAUDE_PLUGIN_ROOT}` is one of the `uv run` options that the Claude plugin directory prescribes for a Python MCP server. It starts the server in the plugin folder, since `${CLAUDE_PLUGIN_ROOT}` holds the plugin's installation directory. As a result, `uv` doesn't pick up a Python interpreter or a file from whatever folder the user has open. A server that needs the user's project reads `CLAUDE_PROJECT_DIR`, an environment variable that Claude Code sets for it.

```json
"args": ["run", "--directory", "${CLAUDE_PLUGIN_ROOT}"]
```

The snippet shows only the start of the `args` list, which continues with further required options.